Dana administers her company's Claude apps gateway. A data scientist reported that every attempt to use the newest Opus in Claude Code was refused, although Dana had the gateway including built-in models automatically.

That was intended. Claude Code 2.1.354, dated December 21, 2026, kept the Claude apps gateway on the 5.5 models. The `auto_include_builtin_models` option left out Opus 5.6 and Sonnet 5.6, and both were refused until an admin listed them under `models`. Dana fixes the report by adding the 5.6 models she wants to that `models` list.

A related change in the same release matters to admins who restrict model choice with `enforceAvailableModels`. When the list allows the previous default model but not the new one, Claude Code was changed to keep the previous default. Before the release, it took the first entry in the list.